**Q: Session start fails with `This runner couldn’t use a folder on its machine`. Where do I look?**

Open the log of the Claude Code self-hosted runner that picked up the session, and read the `[runner:error]` lines. A runner is the process you deploy inside your network to run Claude Code cloud sessions in a self-hosted environment, a feature in public beta on Team and Enterprise plans.

One case has a specific fix. If the folder turns out to be a link to your clone of the repository, name the clone with the runner's `--repository-folder` flag.